Worried about a per-marker fee, the developer of an escape-room hint bot marks only one part of its prompt for reuse, although the tools, game-master instructions, room descriptions and chat history all change on different schedules.

No such fee exists. In prompt caching on the Claude Messages API, those markers are cache breakpoints, set by adding `"cache_control": {"type": "ephemeral"}` to a content block, and they cost nothing in themselves. A single prompt may define as many as 4, enough for one on the last tool definition, one on the instructions, one on the room descriptions and one on the final user message.

The bill follows the quantity of content written to the cache and read from it, plus regular input tokens for anything uncached. Going from one breakpoint to four adds no charge for the breakpoints; going past four is outside the limit.